**Shopping and merchant pilots in Claude Commerce Agents**

A pilot, as the README of Anthropic's commerce-agents repository recommends, implements only part of a backend. A shopping pilot implements search and product details and stubs everything else; each stubbed method returns an unavailable result and changes no prompt bytes. A merchant pilot implements the eight read methods and makes the writes refuse, after which digests and metrics run with no write path.